**Q: My understanding is that the Windsor.ai for Social Ads plugin can change live campaigns too, like adjusting a budget or pausing an ad. Have I got that right?**

Yes. According to Windsor.ai's listing in the Claude marketplace, Windsor.ai for Social Ads lets users set budgets, bids and targeting from Claude. The listing also says that users can pause or enable items at three levels: campaigns, ad sets and individual ads. Both of your examples, adjusting a budget and pausing an ad, fall within what Windsor.ai describes. These controls sit alongside the plugin's features for creating paid social campaigns and reporting on them.